**How to Label Exported Counterparties and Return Them to TRES**

These steps apply after the `tres-export-3rd-party-contacts` skill in the TRES Finance plugin for Claude Code has produced its workbook of unidentified addresses, meaning external counterparty addresses that have no name in TRES yet.

1. **Read the summary.** The skill directs Claude to report the number of unique unidentified addresses it found, the total number of transactions involving them, and a link to the XLSX file. An explanation of the purpose of each of the two tabs follows.
2. **Start with "Address details".** This reference tab shows inflow and outflow transaction counts and USD volumes for each address. Use it to prioritize: the highest-volume counterparties appear first. Its Network column helps narrow down the chain an address is on.
3. **Switch to "Contacts".** Its three columns, Contact Name, Contact Address and Contact Tag, match the TRES contacts import template exactly.
4. **Enter names.** Fill in Contact Name for each address that you recognize.
5. **Add tags if you want them.** Contact Tag is optional. Example values are `Exchange`, `Vendor` and `Treasury`.
6. **Handle the zero address.** If `0x0000000000000000000000000000000000000000` appeared in your data, the skill left it in the export, because you may want to label it "Burn Address" or something similar.
7. **Upload.** When you finish, use the contacts import skill to send the "Contacts" sheet back into TRES.